**In the Anthropic Python SDK, does `with_middleware()` mutate my client or replace its middleware? And do I give it a list like the constructor takes?**

It does neither, and no list is used. `client.with_middleware()` hands back a copy of the client. Middleware, the functions that run around each request, is ordered in that copy with the client's existing entries first and your additions at the end, so the existing ones wrap the new ones.

For several additions, give each function as a separate argument:

```python
client.with_middleware(first, second)
```

This differs from the constructor, which takes a list as in `Anthropic(middleware=[first, second])`.